Priya runs a customer support team whose refund rules and escalation steps all live in Notion. Several times a day an agent asks in the team channel what the policy says, and Priya opens Notion, finds the paragraph and pastes it in. She would rather have Claude look it up.

Claude Tag has a Notion connector for this. Once an admin connects Notion to Claude Tag, Claude can read and search the Notion workspace and ground its answers in what it finds there. This works in any channel where the Notion connector is on, so Priya's support channel needs to be one of them. Claude reaches only the pages and databases that have been shared with its Notion integration, which means the refund and escalation pages must be shared before the agents start asking.